Thirty days before the proxy's current certificate expires is the earliest that the daily renewal of a Claude Enterprise MCP tunnel reports a setup failure you skipped past. Until that certificate's expiry, the proxy goes on serving it, which hides the fault. So when setup errors while you're replacing the certificate authority that setup created, fix the error and rerun setup before taking the next step.